**Pinning the Claude apps gateway image in Amazon ECR**

A deployment that pins an image by its `<version>` tag depends on that tag never quietly moving to another image. The example AWS setup for Claude apps gateway (a sample, not a supported production deployment) ensures this by making tags immutable in its Amazon ECR repository, named `claude-gateway`. The option is `--image-tag-mutability IMMUTABLE` on `aws ecr create-repository`:

```bash
aws ecr create-repository --repository-name claude-gateway \
  --image-tag-mutability IMMUTABLE \
  --image-scanning-configuration scanOnPush=true
```